**SSO and SCIM in a Claude for Teachers organization**

SSO (single sign-on) and SCIM provisioning are standard Claude Enterprise controls available to a US K-12 school or district that runs a Claude for Teachers organization. In Organization settings, an admin can require district SSO, so teachers sign in through the district's identity provider. The admin can also provision members through SCIM, one of two options for automatic account creation, the other being just-in-time (JIT) provisioning. Once automatic account creation is on, email invitations are disabled.